FDA or EMA review, or trials in the US or EU, earn a Level 1 program its own row and paragraph in the drug competitive map from Anthropic's asset-comps skill (anthropics/life-sciences repository). Two sets of Level 1 programs share a row each instead: same-target programs short of Phase 2, and programs limited to a single country outside the US and EU, where alone they are under review or in trials, with no approval anywhere for the indication. Their cited figures move to the Pipeline table. Positioned by the latest stage among their members and listing each with company and stage, these are the Main rivals table's group rows.